A seventh-grade teacher asks Claude for a short, warm-up-style math lesson and assumes the class conversation will be the first thing trimmed to fit.

The math guidance of the `k12-lesson-plan-creation` skill, in Anthropic's k12-teacher-skills repository, says otherwise. Lessons run Launch → Explore → Discuss → Synthesize → Exit Ticket, and Discuss gets at least 10 minutes. For a short warm-up-style request, the guidance tells Claude to shrink the other phases, not Discuss.

Those minutes have required content. Discuss must include at least one named student-to-student talk move; the guidance lists Think-Pair-Share, Turn-and-Talk, partner compare and agree/disagree. The phase must also supply specific discourse prompts rather than generic ones, so the teacher's compact plan still names how students talk to each other and what they are asked.